**Controlling which plugins a team can reach**

To govern plugin access, admins gained four options: marketplaces specific to their organization, provisioning per user, auto-install, and the ability to source plugins from private GitHub repositories, a feature released in private beta. Managing connectors also changed, with a better directory, streamlined controls for admins, and a simpler way to manage which connectors come bundled inside a plugin. All of these arrived in the Cowork update that Anthropic announced on February 24, 2026.